**I assumed I could disable thinking on any of the 5.5 models. Is that right?**

No. Of Opus 5.5, Sonnet 5.5 and Haiku 5.5, Haiku 5.5 is the only one on the Claude API that accepts this setting:

```
thinking: {"type": "disabled"}
```

It has a condition too: it works only at `high` effort or below. Thinking is the reasoning the model writes before and between its answers and tool calls, so disabling it trades accuracy for speed. Sonnet 5.5 doesn't accept `disabled`; its lowest thinking setting is `thinking: {"type": "between_tools"}`, which carries the same limit of `high` effort or below. Opus 5.5 doesn't accept `disabled` either.